**Annotated code: classifying a failed Create a plugin response**

This Python helper maps a failed Create a plugin request in the Claude Platform Plugins API to a next action. It assumes one request per call (`max_retries` set to `0`). With SDK retries on, an earlier request might have been stored whatever the last status says.

```python
def next_action(status, error_code):
    if status in (400, 401, 403, 413):
        return "not stored: fix the cause"
    if status == 429:
        return "not stored: wait for retry-after, resend"
    if status == 409 and error_code == "plugin_name_taken":
        return "check whether my earlier attempt made it"
    if status == 409:
        return "follow the endpoint's failure table"
    if status == 503 and error_code == "registration_pending":
        return "upload as a version of details.plugin_id"
    if status == 404:
        return "check IDs and other causes, else treat as 5xx"
    if status is None or status >= 500:
        return "find out whether it was stored"
```

The `registration_pending` branch must precede the general `5xx` branch because it is the one certain case of storage. The plugin exists, only the registration of its skills with claude.ai is unfinished, and a second create would return `409 plugin_name_taken`. Upload the version even if the response has `x-should-retry: false` or the first scan is still `processing`, then carry on with the version in the successful response.

Both `409` and `404` almost never mean that files were stored, which is weaker than the firm "no" of the first two branches. The final branch covers lost responses (`None`) and other `5xx` statuses, where storage is possible. The checks involve reads, so the key needs a read scope alongside `write:plugins`.